**When to use multi-shot prompting with Claude**

Multi-shot prompting, which means putting multiple sample input/output pairs in a prompt for Claude, is the right choice in two situations. The first is when the prompt needs to handle various edge cases. The second is when you want to show different types of valid responses. One-shot prompting, by contrast, supplies a single example that establishes the pattern, so prefer multi-shot whenever either of those two needs applies.